The Plugins API is the programmatic interface that a Claude Enterprise organization uses to manage its plugins. It covers six jobs. An organization can take an inventory of its plugins, publish new plugins and new versions from its own pipelines, and select which version members are served. It can also control who may use each plugin, download plugin files so that someone can review them, and check a Git marketplace before that marketplace gets connected.